**Troubleshooting: a resource created earlier is not visible**

*Symptom.* An application on Claude Platform uploaded a file through the Files API, and a second service in the same organization cannot reach it. The same thing can happen with a Message Batch or a Skill.

*Likely cause.* The two services are running in different workspaces. A workspace is a division of an organization, and each Claude API request executes inside exactly one of them, with access limited to that workspace's resources. Organization-level calls, such as Admin API requests, are the exception. Files from the Files API, Message Batches from the Batch API and Skills from the Skills API are all workspace-scoped. Prompt caches are likewise isolated per workspace on the Claude API and on some cloud platforms.

*What to check.* On the Claude API, compare the Developer API keys of both services, because a key's type and scope decide where its requests run. On Claude Platform on AWS and Claude Models on Google Cloud (Anthropic managed), those key types play no part. There the request itself names the workspace, so compare the workspace each service specifies.

To match IDs with names, open the Workspaces page in the Claude Console at `platform.claude.com/settings/workspaces` and read the **ID** column, which covers the default workspace as well. List Workspaces in the Admin API also gives IDs, but it leaves out the default workspace unless you pass `include_default=true`.

*Related symptom.* An MCP tunnel missing from the Console may have the same explanation. Tunnels are created in a workspace, and both the **MCP tunnels** list and the MCP server picker for Claude Managed Agents display only those in the current workspace.